# Questions About the Token in a macOS Zoom Video SDK App

These answers follow the macOS environment variables reference in the Video SDK skill of the partner-built Zoom plugin, a Claude plugin kept in the GitHub repository anthropics/knowledge-work-plugins.

**What is `VIDEO_SDK_TOKEN`?**
It is the Video SDK token, which the reference lists under the heading "Runtime-only values". The reference describes it as "server-generated and short-lived."

**Which value signs the token?**
`ZOOM_VIDEO_SDK_SECRET` is the variable used for JWT (JSON Web Token) signing of the Video SDK token. It is a required variable.

**Does the secret go in the macOS desktop app?**
No. Although the secret is required, it is marked "server only". That matches the description of the token as something a server generates.

**Where does a developer get the secret?**
It is found by following Zoom Marketplace -> Video SDK app -> App Credentials.

**How does the desktop app know where to get its token?**
`VIDEO_SDK_TOKEN_ENDPOINT` holds the URL that the desktop app fetches the token from. This variable is required as well.

**Is that URL listed in Zoom Marketplace too?**
The reference points elsewhere for it. The place to find the endpoint's value is the developer's backend deployment config.

**How do the three names relate?**
The server-only `ZOOM_VIDEO_SDK_SECRET` signs the token, `VIDEO_SDK_TOKEN` is the short-lived value that the server generates, and `VIDEO_SDK_TOKEN_ENDPOINT` is the address from which the desktop app fetches it.